**Long sessions on short-lived credentials**

Yuki, a data scientist, heard that her AWS credentials for Claude are short-lived. She has been restarting her Code session every so often to avoid a failure partway through a long refactor.

Her team uses Claude Desktop on 3P (third-party) with Amazon Bedrock and in-app AWS sign-in, and the app handles this renewal itself. It stores her IAM Identity Center token after sign-in and trades it for short-lived AWS credentials when a task or Code session starts. Before each turn, the app checks when those AWS credentials expire. When they are close to expiring, it silently exchanges the stored Identity Center token for new ones.

Yuki can leave the session running. If the stored Identity Center token itself expires or is revoked, the app shows a **Sign in again** prompt, which reopens the AWS access portal in her browser.